**Q: Am I right that the Knowledge Wiki quickstart is supposed to make each question cheaper than searching the original documents?**

Yes, that is the claim in the README of Anthropic's claude-quickstarts repository. It says the Managed Agents: Knowledge Wiki project answers repeated analyst questions from the wiki at a lower per-question cost than raw-document search. The README also says that the answers come with provenance on every fact, meaning each fact is tied to where it came from. The wiki being queried is a versioned memory-store knowledge wiki, which the project builds with Claude Managed Agents by distilling a document corpus once.